At a small design agency, a developer hears that his coding tool is changing how it asks for approval. The agency's administrator had already chosen that behavior for everyone, and he is unsure which choice wins. The administrator's choice stays. When Anthropic announced on August 7, 2026 that auto mode would become the default in Claude Code, it said that nothing changes for users whose Team admin has set a default permission mode in managed settings. Auto mode is the mode in which a classifier checks each tool call in place of a permission prompt. Admins pin an organization-wide default with `defaultMode` in managed settings. By contrast, Pro, Max, Ultra, and Team users with no default set would get an in-product notice and start new sessions in auto mode automatically.